An accounts clerk handles invoices in an old vendor portal that has no API, meaning no programmatic interface that other software can call. Any automation she has heard of seems to need one, and her portal does not have it.

Claude in Chrome reaches this part of the web because it works the way she does, through the browser. It uses the logins she already has, on the tab in front of her. Anthropic names internal tools, legacy portals, admin consoles and invoice systems as examples of what it can access this way.

When the job spans more than one page, say the portal plus an internal tool, she drags the extra tabs into Claude's tab group. Claude then works across all of them.